# Onboarding memo: batch and file permissions on Claude Platform on AWS

To: engineers joining the data pipeline team

Our pipeline runs on Claude Platform on AWS, where AWS IAM authorizes every API route through an action with the prefix `aws-external-anthropic`. You will meet two action families in your first week.

Batch processing has five actions:

- `CreateBatchInference` submits a batch with `POST /v1/messages/batches`.
- `ListBatchInferences` covers `GET /v1/messages/batches`. Note the plural noun.
- `GetBatchInference` covers two routes: `GET /v1/messages/batches/{id}` for metadata and `GET /v1/messages/batches/{id}/results` for the results.
- `CancelBatchInference` covers `POST /v1/messages/batches/{id}/cancel`.
- `DeleteBatchInference` covers `DELETE /v1/messages/batches/{id}`.

Files have four:

- `CreateFile` authorizes `POST /v1/files`.
- `ListFiles` authorizes `GET /v1/files`.
- `GetFile` authorizes `GET /v1/files/{id}` together with `GET /v1/files/{id}/content`.
- `DeleteFile` authorizes `DELETE /v1/files/{id}`.

The two `Get` actions share a pattern that surprises newcomers: one action covers both the metadata route and the download route. A role that checks on a batch with `GetBatchInference` can also fetch that batch's results. A role holding `GetFile` can pull down the file's bytes, so read-only access to files goes further than seeing a list.

Keep this in mind when you attach a managed policy, which is a ready-made policy for a common access pattern. `AnthropicReadOnlyAccess`, `AnthropicInferenceAccess` and `AnthropicLimitedAccess` each contain a `Get*` wildcard, and that wildcard matches `GetBatchInference`. A principal (the IAM identity making the request) with any of these three policies can download batch results.